Tomás, an IT lead at a retail chain, wants to bring a colleague who is currently an Owner in Claude Enterprise under the team's limits on models and features, while she keeps her admin rights. He is unsure which step comes first.

The setting he needs is Owner access, in beta on Claude Enterprise since Anthropic's announcement of October 20, 2026. It gives a custom role an Owner's admin permissions, and it applies to members whose role is set to Custom. For that reason, Anthropic advises adding an Owner to the group before changing their role.

So Tomás turns on Owner access on the role's Permissions tab in Organization settings > Roles and adds his colleague to one of that role's groups. Only after she is in the group does he change her role from Owner to Custom.